**Study notes: schemas and checks on agent output in the Claude Cookbooks**

Three Claude Agent SDK recipes in Anthropic's Claude Cookbooks repository (folder `claude_agent_sdk`) give an agent's findings a structured form or put a check on them.

*Staged JSON in security work.* Recipe 06, "The Vulnerability Detection Agent," threat-models a C target and hunts for memory-safety bugs using the built-in `Read`/`Grep`/`Glob` tools rather than hand-rolled file access. Threat modeling happens in a bootstrap-then-interview `ClaudeSDKClient` session, whose product is `THREAT_MODEL.md`. Finding, triaging and reporting are chained as separate `query()` calls that emit schema-conformant JSON, ending in a report a reviewer can act on.

*Skeptics in parallel work.* Recipe 08 covers dynamic workflows, in which a generated JavaScript script orchestrates subagents. They are triggered with the `Workflow` tool and `allowed_tools`, and run progress can be streamed. The scripts use `agent()`, `parallel()`, `pipeline()`, phases and structured output schemas. In its adversarial verification pattern, one verifier per claim runs in parallel, and no verdict counts until a skeptic agent has challenged that verifier.

*Trustworthy output in unattended work.* The standalone recipe "Build a Scheduled Repository Reviewer" has a read-only agent review a repository on a schedule, resuming its session so that a full baseline review is followed by short follow-ups. After two cycles run by hand in the notebook, the companion script `scheduled_review.py` puts it on a schedule. Its output follows three rules:

- The `VERDICT:` line comes from the structured reply's own field.
- The completion line appears only after verified success.
- A run that exceeds a bound is handled by a narrow `ResultError` catch and exits non-zero with `REVIEW-RUN-INCOMPLETE`.